**Transcripts and Safety Cases in customer-owned storage**

Transcripts and Safety Cases are two kinds of files that an Enterprise Frontier Safeguards (EFS) workspace can deliver to customer-owned storage, a bucket in your own cloud account. EFS is in beta. The two kinds share one bucket, and you can't choose one without the other. Setup has two parts, in order: check that the bucket can receive these files, then select that bucket for the workspace.